**Bookmarking and scheduled messages in Zoom Team Chat**

Adding a bookmark and removing one share a single Zoom operation: PATCH `/chat/messages/bookmarks`, named `addOrRemoveABookmark`. A GET on that path returns the bookmark list through `fetchBookmarks`. To delete a scheduled message, send DELETE to `/chat/messages/schedule/{draftId}` (`deleteScheduleMessage`); to see scheduled messages, send GET to `/chat/messages/schedule` (`listScheduledMessages`). The four operations sit in the Chat Messages tag of the Zoom Team Chat API, as inventoried by the Zoom plugin's `team-chat.md` file in anthropics/knowledge-work-plugins.